Every MCP server behind a Claude Enterprise MCP tunnel should require OAuth when the tunnel client's image trusts the certificate authority (CA) of a forward proxy, since that trust lets the proxy make requests of its own to those servers. This situation comes with inspecting all connections. That option also calls for WebSocket settings on the forward proxy, and it is acceptable only where the proxy can be trusted with the connect token as well as the setup token.